**I put `"CLAUDE_CODE_RESTRICTED": "1"` under `env` in my `settings.json`, since any Claude Code variable can go there. Why isn't my session in restricted mode?**

Not every variable works from a settings file, and this is one of the exceptions: Claude Code ignores `CLAUDE_CODE_RESTRICTED` in a settings file's `env` block. Set it in your shell before launching instead:

```bash
export CLAUDE_CODE_RESTRICTED=1
claude
```

A value of `1` starts the session in restricted mode. The effect is identical to the command-line flag, so this works too:

```bash
claude --restricted
```

Check your version as well, because the variable needs Claude Code v2.1.248 or later.